**Q: Can I control which models a team gets in Claude Enterprise, and stop them from cranking effort to the top?**

Yes, with custom roles. Open the role editor under Organization settings > Roles and use the Models tab. There you choose which Claude models the role can use and the maximum effort level members can select on each model, and you set the role's default model and default effort level. The organization-level model setting is the ceiling, so a role can't grant a model that is disabled for the organization. These settings affect only members whose role is "Custom." Haiku models can't be disabled, and the model router (beta) can override limits for members who have Auto.